Two people at a publishing house ask the account's primary owner for access on the same day. An analyst only wants to look at which Claude add-ons exist. A release engineer needs to ship updates and adjust who may use them. The owner wonders what each credential should permit.

The Plugins API for eligible Claude Enterprise organizations uses an Enterprise Admin API key with two permissions:

- `read:plugins` to view plugins
- `write:plugins` to publish, set versions, or change access

The analyst's task is viewing, which `read:plugins` covers. The engineer's tasks of publishing a plugin, setting the version members get and changing who can use it fall under `write:plugins`, with `read:plugins` added for viewing. The primary owner creates the key in Organization settings > API.